Reading through the dependency tree of a radio station's show-notes generator, a Rust developer spots rustls. He didn't add it. The tool's other network code encrypts its connections with the library that the operating system provides, and he would like the calls to Claude to do the same.

The Anthropic Rust SDK (the `anthropic` crate) uses rustls for TLS, the protocol that encrypts connections, unless told otherwise. Its `native-tls` Cargo feature puts the system's TLS library in place of rustls:

```bash
cargo add anthropic --features native-tls
```

A project that never turns this feature on stays with rustls, so the choice has to be made on purpose. The Rust SDK is a beta release, which means that a minor version before 1.0 can bring breaking changes.